**Typos that load silently in a plugin marketplace**

A misspelled key in a Claude Code marketplace file is skipped rather than rejected, so this entry loads with no complaint:

```json
{ "name": "my-plugin", "source": "./plugins/my-plugin", "descripton": "Lint rules" }
```

An entry's `relevance` (topic and signals), `metadata` (free-form) or `experimental` (component declarations) is likewise ignored at load time if its value is anything but an object. `claude plugin validate` reveals both kinds of mistake as Warnings. It looks for unknown keys at the top level of `marketplace.json`, under `metadata`, in entries and under `relevance`, and prints `Unknown field 'x'`.